**What custom content documents let you define**

Custom content documents, a document type in the Claude API citations feature, let the developer define chunks of any size. A chunk is a piece of the document that Claude can cite as the source of a claim. Because the developer writes the chunks, the developer also controls the minimum citation unit, the smallest piece of text that a citation can refer to. A chunk can be as large as an entire help center article. By contrast, the minimum unit for a plain text document is one sentence.